The extractor's system prompt in the Claude Cookbook guide "Content policy enforcement with Claude" is two sentences long. It is passed as the `system` argument of the Python `messages.create` call that pulls typed fields out of each piece of content. The wording limits Claude's role to reporting what it observes. The policy decision is left to the rule engine, which evaluates compiled rules against those fields and never calls a model.

```python
system="You extract facts. You decide nothing about policy; report only what you observe."
```